**What the Claude Tag API's lists cover**

The lists of the Claude Tag API, a beta available to Claude Enterprise organizations, contain set-up items only. A Slack channel is set up when Claude Tag holds a settings record for it, so List Slack Channels leaves out every channel without one. The API therefore can't serve as the complete roster of a workspace's channels. Slack holds that full list.